**Go SDK, Claude bash tool: what goes inside `ToolUnionParam`?**

*Also need the PHP version for a sibling service.*

In the Go SDK for the Claude API, set the `OfBashTool20250124` field to a pointer to an empty `ToolBash20250124Param`:

```go
anthropic.ToolUnionParam{OfBashTool20250124: &anthropic.ToolBash20250124Param{}}
```

Watch the word order: the field reads `BashTool`, while the struct reads `ToolBash`. The PHP SDK declares the same tool by instantiating a class in the `tools` argument:

```php
tools: [new \Anthropic\Messages\ToolBash20250124()]
```

Both correspond to the JSON `{"type": "bash_20250124", "name": "bash"}`. Nothing is filled in because the bash tool is Anthropic-defined and its input schema is built into the model. It is client-executed, so the Go and PHP services run the commands themselves and reply with `tool_result` blocks.